**Want a status line saying what Claude is doing mid-thought. Feed it from the summary?**

*Research assistant, Claude Opus 5.6, streaming. I figured I'd show the latest piece of the summary as the status text.*

The summary comes too late for that job. On Claude Opus 5.6, and on Claude Sonnet 5.6 too, a thinking block's summary is sent only after the reasoning in that block is finished, so your status line would stay blank during the period it's meant to cover.

Use thinking titles. Set `display` to `"titles"` where you currently have `"summarized"`; titles are requested as a replacement for summaries. In the Claude API stream, every `thinking_delta` event that has text then carries one title, which you can put in the status line to show what Claude is working on while it thinks.